Freshly granted access doesn't always take effect immediately in AWS, Google Cloud or Azure, so a linking attempt in the Verification Portal for Claude Platform can fail simply because it ran too soon. The portal then shows “Couldn’t verify access”. Hold off for one minute and retry with **Try again**. Should the check keep failing, the message comes with a list of likely causes to go through, and the setup steps can be reopened by clicking **Back to instructions**.